**Checking whether a routing setup was covered by observation**

Before relying on the rules for how `thinking` blocks fare when a conversation changes models, a developer can compare their setup with the conditions under which those rules were seen in practice. The platform was the Claude API. Both `"drop_block"` and `"error"` were exercised as values of `prefix_mismatch_behavior`. Four models took part: `claude-fable-5`, `claude-fable-5-1`, `claude-opus-5` and `claude-opus-5-5`.